# Worked example: splitting a Claude agent's task time into calls and tokens

An agent's task on the Claude API spends time in two places, the fixed cost of each call and the writing of output. Fit every call's seconds against its output tokens:

```
seconds per call = a + b per 100 output tokens
output tokens per second (OTPS) = 100 / b
seconds from calls  = calls per task × a
seconds from tokens = output tokens per task × b / 100
```

The slope `b` captures the extra time that extra tokens cost. The intercept `a` is paid on every call and is roughly time to first token plus network time.

The Claude Cookbook's latency eval (November 2, 2026) produced these values for an average task at medium effort, adaptive thinking and standard speed:

| Model | Calls | Output tokens | From calls | From tokens |
|---|---|---|---|---|
| Opus 5.5 | 3.5 | 856 | 1.9s | 5.6s |
| Sonnet 5.5 | 3.3 | 870 | 1.0s | 3.7s |
| Haiku 5.5 | 3.9 | 2,492 | 1.2s | 4.3s |

Tokens outweighed calls in every row. That is the condition under which a smaller model helps, because Sonnet and Haiku usually write output faster than Opus. Yet Haiku 5.5 spent longer on tokens than Sonnet 5.5 did, since it needed 2,492 of them against 870.

The medians agreed. Against the Opus 5.5 medium baseline (6.2s median, 98.4% correct), Sonnet 5.5 saved 2.7 seconds and Haiku 5.5 saved 2.2. Both gave up accuracy at medium, 3.9 points for Sonnet 5.5 and 2.4 for Haiku 5.5.